Hannah, a freelance developer, has finished coding a checkout change but has no colleague to look it over. She worries about hidden bugs, security holes, and places where she broke the project's style, and she does not want a flood of warnings with no sense of which ones matter.

The Feature Dev plugin, listed in the Claude marketplace, has an agent named code-reviewer for this. It catches three kinds of problems: bugs, security issues, and convention violations, which are departures from the way the project normally writes code. Its findings are confidence-scored, so each one carries a measure of how sure the reviewer is about it. In the plugin's 7-phase workflow, started with `/feature-dev`, quality review is the sixth phase, directly after implementation and before the final summary.